# Fields a resume must keep the same

A resume on a message thread (beta) in the Anthropic Go SDK continues a turn that stopped early, and it must leave most request fields unchanged. Among them are the model, the user profile, the workspace and the set of MCP servers in use. Params can be replaced one by one on a resume, but these fields have to match the call that stopped.